**Self-test: client-side fallback retries, true or false**

These statements concern client-side fallback, the beta Claude SDK middleware that retries a refused request on fallback models. An entry is one item in the fallback list.

**1. A streamed request always moves on while fallback models remain.**
False. Continuing in a stream requires a credit token, and some refusals have none, so the stream can end in the refusal. The cases vary by SDK. Retry without streaming, or deal with the refusal in your own code.

**2. The retry starts from fresh settings suited to the fallback model.**
False. It sends your original settings, and a fallback model that doesn't accept one of them can produce a 400 error. On the entry, set the field named in the error to another value, or to `null` to remove it.

**3. Fast mode is worth checking when a retry returns 400.**
True. `speed: "fast"` is a common cause, because it travels with the original settings to a model that might not accept it.

**4. In a Ruby stream, every setting on an entry applies.**
False. The Ruby, TypeScript, C# and Java SDKs apply only an entry's `model` and `speed` in a stream. For anything else, set the value on the request or turn streaming off for that request.

**5. `usage.fallback_credit` tells you whether the fallback credit applied.**
True, with one condition: read it on a non-streaming response.